The Sonos plugin for Claude reports on a Sonos system as well as controlling it. According to its Claude marketplace listing, a user can "see what's playing anywhere in your home" directly from Claude. Its tool list includes `get_now_playing` and `get_households_and_groups_and_players`, a tool whose name refers to three parts of a Sonos setup: households, groups and players.